LinkedIn Posts Skills - Automations.app, a Claude marketplace plugin with 12 LinkedIn post skills, is described in its listing as instruction-only, with "no built-in network client or telemetry." The listing attaches two cautions to that claim. The AI host running the plugin may process inputs remotely, and optional authorized tools may send queries or report parameters to providers.